Asking for too much in a cease-and-desist letter can hurt the sender later: should the dispute reach litigation, an overbroad demand serves as evidence of bad faith. That risk is the reason Claude is told to pick the actual remedies and keep them in proportion to the harm done. The proportionality requirement appears in the demand step of send mode in the `cease-desist` skill, part of Anthropic's claude-for-legal ip-legal plugin.